A lecturer arrives five minutes late to her online seminar and finds that a student switched off an AI feature while waiting. Dmitri, the university's app developer, wants her Windows client to show what changed and let her decide.

The Zoom Meeting SDK for Windows raises `onAICompanionFeatureTurnOffByParticipant` when a participant turned off an AI Companion feature before the host joined. In the partner-built Zoom plugin from Anthropic's knowledge-work-plugins repository, its `IAICompanionFeatureTurnOnAgainHandler` supplies two lists, each an `IList<AICompanionFeature>*`, through `GetFeatureList()` and `GetAssetsDeletedFeatureList()`. The host then calls `TurnOnAgain()` to restore the features or `AgreeTurnOff()` to keep them off.

```cpp
void onAICompanionFeatureTurnOffByParticipant(
    IAICompanionFeatureTurnOnAgainHandler* handler) override
{
    if (handler) {
        IList<AICompanionFeature>* features = handler->GetFeatureList();
        IList<AICompanionFeature>* deletedAssets =
            handler->GetAssetsDeletedFeatureList();
        handler->TurnOnAgain();
        // handler->AgreeTurnOff();
    }
}
```